Before entering an AWS account, Google Cloud project, or Azure subscription ID in Anthropic's Verification Portal, ask two questions. Do you offer your end customers zero data retention (ZDR)? Does this account already have ZDR or a data retention exemption? A yes to either means that a conversation with your Anthropic account team comes before linking. This is the data retention consideration for linked cloud accounts, the feature that lets approved Anthropic programs apply where you use Claude.